The index parser in `rerank_results`, part of the Claude Cookbook's retrieval augmented generation (RAG) guide (July 2024), splits Claude's reply on commas and strips whitespace from each piece before converting it to an integer. That made spacing irrelevant in the recorded Level 3 run (Claude 3 Haiku generating, Claude 3.5 Sonnet judging), where the re-ranker wrote both "0,2,7" and "0, 4, 7".

```python
for idx in indices_str.split(","):
    try:
        relevant_indices.append(int(idx.strip()))
    except ValueError:
        continue  # Skip invalid indices
```